**Q: If two problems in a claude-tag-oncall chart are related, they'd be drawn as light and dark shades of the same colour, with a legend to explain them, right?**

That's mistaken on both counts. Under the charts reference in Anthropic's claude-tag-oncall plugin, each kind of problem gets its own distinct hue, never shades of one hue, and a chart uses at most three hues. Anything normal is grey, so colour appears only on problems. As for the legend, series are labelled at their line ends instead. An on-chart legend appears only where a particular chart's spec calls for one, as the spec for the time chart's overview does.